**Keeping a member out versus signing them out**

Stopping someone from coming back to a Claude organization takes one of two steps. Removing them from the organization works, and an organization with single sign-on can instead block them in its identity provider. Ending the person's sessions is not enough, since a signed-out member holds the same role as before and may log in again immediately. Ending sessions alone is what the Claude API's Sign Out User endpoint, `POST /v1/organizations/users/{user_id}/sign_out`, is for; it is in beta for Claude Enterprise organizations.